**Examples in prompts to Claude**

Examples included in a prompt to Claude serve three purposes, according to the evaluation set in the Claude Cookbook's Retrieval Augmented Generation guide, published July 2, 2024, whose recorded run used Claude 3 Haiku and Claude 3.5 Sonnet. They reduce misinterpretation of the instructions. They enforce a consistent structure and style. They also guide Claude toward the output that the prompt writer wants.